# Decision guide: choosing a Zoom Layers API pattern

The Zoom Layers API draws custom video layouts in a meeting. The Immersive Experiences guide in the Zoom plugin for Claude (Anthropic's knowledge-work-plugins repository) matches six patterns to their key APIs, and these questions lead to one of them.

**Does the meeting need live data panels beside the participants?** Choose the interactive dashboard, which uses `drawParticipant` and `drawWebView`.

**Does it need custom positions with animated overlays?** Choose the game show, which uses `drawParticipant`, `drawImage` and `drawWebView`.

**Is neither needed?** The other four patterns rely on `drawParticipant` and `drawImage`:

- For 2-3 hosts on a custom background, use the podcast layout.
- For a large host with a row of guests, use the talk show.
- For a prominent teacher with student thumbnails, use the classroom.
- For a company background with participant positions, use the branded meeting.

**Which capabilities does the quick start declare?** It imports `zoomSdk` from `@zoom/appssdk` and configures it as follows.

```javascript
await zoomSdk.config({
  capabilities: [
    'runRenderingContext', 'closeRenderingContext',
    'drawParticipant', 'clearParticipant',
    'drawImage', 'clearImage',
    'getMeetingParticipants', 'onParticipantChange'
  ],
  version: '0.16'
});
```

This list contains both key APIs of the four `drawParticipant` and `drawImage` patterns. It does not contain `drawWebView`, which the game show and interactive dashboard patterns name as a key API.

**What should be checked afterwards?** The guide recommends keeping `zIndex` values in the 0-10 range. It also recommends testing on lower-end hardware, since "not everyone has a fast machine".